**Q: Does Anthropic have a sample project for building a support chatbot that can pull answers from my own docs?**

Yes. The Claude Customer Support Agent is a quickstart that lives in the `customer-support-agent` directory of Anthropic's GitHub repository anthropics/claude-quickstarts. It is a chat interface for customer support, with Claude producing the responses and Amazon Bedrock Knowledge Bases handling knowledge retrieval. Your documents go into a Bedrock knowledge base, and the app looks up context there during a conversation. The README describes the project as advanced and fully customizable. Like the other projects in the Claude Quickstarts collection, it is meant as a foundation that you build on and adapt to your own needs.